The connection lifecycle in the Zoom plugin's WebSocket connection guide (`connection.md`, in Anthropic's knowledge-work-plugins repository) has five steps. First, the client generates a Server-to-Server (S2S) OAuth access token. Second, it opens the WebSocket connection to Zoom with that token. Third, it receives events in real time. Fourth, it handles disconnects and reconnects. Fifth, it closes the connection when done.